**Q: I assume that when a query mentions both REST and MCP, the sample router in the Zoom plugin's `zoom-general` skill makes REST the primary skill. Correct?**

Not quite: MCP is checked before REST. In this sample code from Anthropic's knowledge-work-plugins repository, `s` holds the keyword signals that `detectSignals` found in the query, and `pickPrimarySkill` returns the first match. The order is custom meeting UI, MCP, REST, custom video, and finally `zoom-general` as the fallback.

```ts
function pickPrimarySkill(s: ReturnType<typeof detectSignals>): SkillId {
  if (s.meetingCustomUi) return 'zoom-meeting-sdk-web-component-view';
  if (s.mcp) return 'zoom-mcp';
  if (s.restApi) return 'zoom-rest-api';
  if (s.customVideo) return 'zoom-video-sdk';
  return 'zoom-general';
}

function buildChain(primary: SkillId, s: ReturnType<typeof detectSignals>): SkillId[] {
  const chain = [primary];
  if (s.oauth && !chain.includes('zoom-oauth')) chain.push('zoom-oauth');
  if (s.webhooks && !chain.includes('zoom-webhooks')) chain.push('zoom-webhooks');
  return chain;
}
```

`buildChain` then appends `zoom-oauth` and `zoom-webhooks` as secondary skills when their signals are present and they aren't already in the chain.